**Q: Why does the settings response have three HIPAA fields instead of one?**

Each covers a different scope in the Compliance API endpoint `GET /v1/compliance/organizations/{organization_id}/settings`:

- `hipaa_compliance_enabled` (admin setting "HIPAA configuration") reports whether the organization has the HIPAA configuration. It is always included.
- `hipaa_claude_code_cowork_restrictions_enabled` reports whether that configuration also applies to Claude Code and Cowork in local mode.
- `hipaa_full_configuration_enabled` (admin setting "Unified HIPAA configuration") reports whether it also applies to unified Claude, Claude Code cloud sessions and other cloud features.

The last two are reported for Claude Enterprise organizations. `hipaa_full_configuration_enabled` is false while zero data retention applies to Claude Code, which you can check with `claude_enterprise_claude_code_zero_data_retention_enabled`.